`auth: http://your-auth-server:8080` is a proxy route that exposes an OAuth authorization server through an MCP tunnel on Claude Platform (research preview). It sits next to the MCP server's route:

```yaml
routes:
  mcp: http://your-mcp-server:8080
  auth: http://your-auth-server:8080
```

After editing `routes`, restart the proxy with `docker compose restart mcp-proxy`, or run `helm upgrade` if the stack was installed with Helm.